# Worked example: planning a documentation assistant with the Bedrock course

A Python developer wants to add an assistant to her company's app. It should answer questions from product manuals, using Claude through Amazon Bedrock. She compares her task list with the Claude Academy course "Claude with Amazon Bedrock".

**Step 1: hold a conversation.** The assistant must authenticate, send requests, keep track of a dialogue, and follow a system prompt. The "Working with the API" module has 9 lessons on API authentication, basic requests, conversation management, system prompts, and structured output generation, so this step is covered.

**Step 2: find the right passages.** Answering from manuals calls for retrieval augmented generation (RAG), in which relevant text is retrieved and given to the model. The 10-lesson "Retrieval Augmented Generation" module is an implementation guide for production RAG systems. She notes its topics: text chunking, embeddings, hybrid search with BM25 (a keyword ranking method), multi-index architectures, reranking, and contextual retrieval.

**Step 3: use Claude's advanced features.** Some manuals include pictures, which makes vision relevant to her. Configuring and optimizing Claude's advanced features is among the course's outcomes, and the features named are extended thinking, vision capabilities, and prompt caching.

**Step 4: measure the prompts.** She wants evidence that a revised prompt is better than the old one. The course teaches building evaluation frameworks for prompts with two grading approaches. Model-based grading has a model judge the output, and code-based grading checks it with a program.

All four steps map to material in the course. The API and RAG modules alone account for 19 lessons of her study plan.